# Worked example: annotating one session's webhook log

An endpoint subscribed to Claude Managed Agents session webhooks (beta) logged these event types for one research session. The session had a budget amount of "500", which is $5 because the amount is in cents.

```text
1  session.status_run_started
2  session.thread_created
3  session.status_rescheduled
4  session.status_run_started
5  session.thread_idled
6  session.outcome_evaluation_ended
7  session.updated
8  session.budget_reached
```

**Lines 1 and 4.** The same event appears twice because it accompanies each move into `running`. On the session's event stream the matching name is `session.status_running`; likewise, the stream's `session.status_idle` is the `session.status_idled` webhook.

**Line 2.** A multiagent thread opened. Either the session's agent called an additional agent that began work, or the session's advisor was consulted. The threads of a workflow run emit this event as well.

**Line 3.** A transient error occurred, and the session retried automatically. An unrecoverable error would have produced `session.status_terminated`, which archiving also produces.

**Line 5.** An agent in the multiagent interaction was waiting for input.

**Line 6.** Outcome evaluation finished for one iteration.

**Line 7.** A property of the session changed, here its name.

**Line 8.** The session hit its budget and paused. No second notice will come for the value "500"; only a changed budget makes the event fire again.

The log has no `session.status_idled`, yet that does not show that nothing needed an answer. A call to an async tool can wait while the session is still `running`, and the idle webhook might not fire for it. Such calls are answered from the event stream as they arrive.